**When does Claude actually learn that I ended an async tool call early? Do I send something right away?**

That depends on whether the conversation is still active. If your application has stopped work on it, no request to the Claude API is needed. Add the `failed` result to `messages`, and it takes effect the next time you send the conversation. If the conversation continues and you want to end just one call, include the `failed` result in your next request.

One case has its own handling. When the last response contains a server tool call or an MCP connector call that has no result, follow the separate rules for requests with server tools.